A trivia-game company tests its question-writing agent on a fixed local archive and wants it to stay off the web during those runs. The developer assumed the environment's network setting took care of that, yet the agent still fetched outside pages.

In Claude Managed Agents, only one of the environment's `networking` choices, `limited`, restricts the `web_search` and `web_fetch` tools. Any other choice leaves them unrestricted by networking. Both tools run on Anthropic's servers, and a bare `agent_toolset_20260401` entry enables them.

The direct fix is to disable them in the toolset itself:

```json
{
  "type": "agent_toolset_20260401",
  "configs": [
    { "name": "web_fetch", "enabled": false },
    { "name": "web_search", "enabled": false }
  ]
}
```

If he later enables a web tool under `limited` networking, the sites it needs also belong in the environment's `allowed_hosts`.